**Test plan: verifying a handler for Claude's text editor tool**

Scope: the code that executes commands for the text editor tool. Claude sends each command as a tool use request, and since the tool is client-side, this handler carries it out in our environment. The tests feed it requests and check the outcome.

**T1. File view.** Input:

```json
{"command": "view", "path": "primes.py"}
```

Expected: the handler extracts the path and reads the file.

**T2. Directory view.** Input:

```json
{"command": "view", "path": "src/"}
```

Expected: a listing of the directory's contents.

**T3. Result placement.** For both T1 and T2, the output goes back as a `tool_result` content block, and that block sits inside a new message with the role `user` that continues the conversation.

**T4. Truncation.** Configure the tool with `"max_characters": 10000`, the optional setting that controls truncation of large file views, and view a file longer than that. Expected: the handler itself cuts the contents to 10,000 characters before returning them.

**T5. Version check.** Whenever `max_characters` is set, the tool's `type` is `text_editor_20250728` or a later version. An older version paired with the parameter fails this test, since the two are incompatible.

**T6. Replacement.** Input:

```json
{
  "command": "str_replace",
  "path": "primes.py",
  "old_str": "for num in range(2, limit + 1)",
  "new_str": "for num in range(2, limit + 1):"
}
```

Claude assembles requests of this shape with the old and new text. Expected: the handler reads out the path, the old text and the new text, applies the substitution to the file, and returns the results to Claude.